**Q: Give me the short version: how does a SPIRE workload authenticate to the Claude API?**

With the SPIRE OIDC Discovery Provider running and publicly reachable, Anthropic's Workload Identity Federation (WIF) takes three steps.

1. Register the OIDC discovery URL with Anthropic as a federation issuer.
2. Write a federation rule that matches the workload's SPIFFE ID, the URI of the form `spiffe://<trust-domain>/<path>`.
3. Have the workload present its JWT-SVID to Anthropic's token-exchange endpoint.

The JWT-SVID is the signed JSON Web Token that SPIRE issues on demand through the Workload API, and its `sub` claim holds the SPIFFE ID. When fetching it, the workload requests the audience `https://api.anthropic.com`, which is also the value for the rule's `audience` matcher.